Writing a drone-survey planner in Go, Hiroshi described his address-lookup function for Claude, assigned the list of descriptions straight to the request, and got a type mismatch.

The Anthropic Go SDK defines a tool as an `anthropic.ToolParam` with a `Name`, a `Description` wrapped in `anthropic.String(...)` and an `InputSchema`. The `Tools` field of `anthropic.MessageNewParams`, however, expects `[]anthropic.ToolUnionParam`. A short loop bridges the two by placing a pointer to each definition in `OfTool`:

```go
toolParams := []anthropic.ToolParam{
	{
		Name:        "get_coordinates",
		Description: anthropic.String("Accepts a place as an address, then returns the latitude and longitude coordinates."),
		InputSchema: GetCoordinatesInputSchema,
	},
}
tools := make([]anthropic.ToolUnionParam, len(toolParams))
for i, toolParam := range toolParams {
	tools[i] = anthropic.ToolUnionParam{OfTool: &toolParam}
}
```

`GetCoordinatesInputSchema` is an `anthropic.ToolInputSchemaParam` defined elsewhere in his program. He now sets `Tools: tools` in the request, and any tool added to `toolParams` later is converted by the same loop.